**Viewing registered buckets in the Claude API**

Newest first is the order in which the Claude API returns an organization's External Storage, the buckets it has registered from its own cloud account. That list comes from `GET /v1/organizations/external_storage`, known in the beta reference as List External Storage. When only one item is wanted, its ID goes at the end of the path, as in `GET /v1/organizations/external_storage/{external_storage_id}`, and the operation is Get External Storage.